`{"type": "agent", "id": agent.id, "version": agent.version}` is the reference-object form that `client.beta.sessions.create` accepts for `agent` in the Anthropic Python SDK for Claude Managed Agents. It carries the agent's ID together with a version. A shorter alternative passes the ID string alone. Neither form defines a new agent; each one identifies an agent returned by an earlier `agents.create()` call.

```python
# Reference object with a version
session = client.beta.sessions.create(
    agent={"type": "agent", "id": agent.id, "version": agent.version},
    environment_id=environment.id,
)

# Bare ID string
session = client.beta.sessions.create(
    agent=agent.id,
    environment_id=environment.id,
)
```